`fs.readFileSync("image.png").toString("base64")` is the line that prepares a local file for Claude API vision in TypeScript: it reads the file and produces a base64 string. The string goes in the `data` field of an image block whose source has `type: "base64"` and `media_type: "image/png"`. The `fs` module must be imported first.

```typescript
import fs from "fs";

const imageData = fs.readFileSync("image.png").toString("base64");

const response = await client.messages.create({
  model: "claude-opus-5-6",
  max_tokens: 16000,
  messages: [
    {
      role: "user",
      content: [
        {
          type: "image",
          source: { type: "base64", media_type: "image/png", data: imageData },
        },
        { type: "text", text: "What's in this image?" },
      ],
    },
  ],
});
```